A DevOps engineer is setting up the OpenTelemetry collector for his team's Claude Code sessions and is deciding which logging variables to enable. Teammates often ask Claude to read a token from a config file and use it in a deploy command, with Claude scripting those steps together.

That scripting is Code Mode, the experimental Claude Code feature in which Claude writes JavaScript that makes several tool calls in one step. It needs v2.1.329 or later when OpenTelemetry events and metrics are on. The code can read a value, such as a token in a file, and pass it to another tool call. If his backend shouldn't receive those values, he leaves `OTEL_LOG_TOOL_DETAILS` unset. Calls from the code are reported as `tool_decision` and `tool_result` events under each tool's usual name, such as `Bash`.